**Asking Claude for as much output as fits**

*My prompts vary a lot in length. Must I count input tokens first to work out how much output room Claude has left?*

No counting is needed. The Messages API has a stop reason, `model_context_window_exceeded`, that reports when the response filled the model's context window. Set a large `max_tokens`, send the request, and check `stop_reason` afterward. This Python example uses `client.beta.messages.create`:

```python
import anthropic

client = anthropic.Anthropic()

response = client.beta.messages.create(
    model="claude-opus-5-6",
    messages=[{"role": "user", "content": "Write a detailed history of chess."}],
    max_tokens=20000,
)

if response.stop_reason == "model_context_window_exceeded":
    print("Context limit reached")
```

When that branch runs, you received the maximum possible tokens for your input size. Treat the response as truncated.